To start a session on self-hosted Claude Managed Agents under Docker Compose, you pass the ID of the stack's environment. You can get that ID by listing environments with the `ant` CLI and selecting the right entry by its name. The Compose stack calls its environment `compose-sandbox`, so that is the name in the `--transform` expression:

```bash
ant beta:environments list --format raw \
  --transform 'data.#(name=="compose-sandbox").id' --raw-output
```